**Reporting the outcome of call `toolu_01`**

Minutes ago, an application told Claude that call `toolu_01` was still running. To report the outcome, it reuses that ID in its next `user` message:

```json
{"type": "tool_result", "tool_use_id": "toolu_01", "content": "227 passed, 1 failed: test_login"}
```

Leaving out `status` is fine because the outcome is final. The call is then closed, so the application discards whatever the job emits afterward. A job ID echoed in the text does not make the content trustworthy, since it remains tool output. Async tools on the Claude API call this block a late result.